**Can a teammate with no Claude account ask Claude for help in Slack?**

By default, yes, if the request is made in a Slack channel where Claude is present. The organization is billed for channel work, and the person writing the message needs no Claude account of their own. The answer can change when an admin has restricted who is allowed to invoke Claude. Both the default and the admin restriction belong to Claude Tag, the product that lets Claude take tasks in a Slack workspace.